**How do I update an external key with curl?**

*First time touching this. What's the curl command for editing an external key on the Claude API?*

Send the request to the Update External Key endpoint on `api.anthropic.com`, with the key's ID in the path and your API key as a bearer token:

```bash
curl https://api.anthropic.com/v1/organizations/external_keys/$EXTERNAL_KEY_ID \
    -H 'Content-Type: application/json' \
    -H 'anthropic-version: 2026-10-21' \
    -H "Authorization: Bearer $ANTHROPIC_API_KEY" \
    -d '{}'
```

The JSON body after `-d` is where the fields to change belong, for example `-d '{"display_name": "prod-us-key"}'`. Fields you leave out stay unchanged. The body can also carry `geo` or `provider_config`, but neither can be changed once a workspace references the config, and a Google Cloud key's provider and `key_name` can never be changed.